Voice orders at a hardware wholesaler pass through a transcription vendor, then Claude, then a hosted CRM. Drawing the data-flow description, the developer labels the whole chain "not stored" because the company's agreement with Anthropic says so.

The label fits only part of the chain. Legacy zero data retention (Legacy ZDR) is Anthropic's commitment not to store prompts or responses at rest after the Claude API response is returned, except where needed to comply with law or combat misuse. Data processed by third-party websites, tools, or other integrations is not covered. The transcription vendor and the CRM handle the orders under their own terms. Some services may have similar offerings, so the developer should review each one's data handling practices and label each hop separately, reserving Legacy ZDR for eligible Claude API features.